**600 video frames per request on any model?**

*I read that the Claude API takes 600 images per call, so I'm extracting frames as PNG and filling requests to the brim. Gotchas?*

Several. The 600 cap drops to 100 per request for models with a 200k-token context window, and claude.ai allows just 20 per turn. Beyond 20 images, a lower per-image dimension limit applies to every image in the request; keeping both dimensions at 3,000 px or less stays under it on all platforms.

PNG is fine, as are JPEG, GIF, and WebP. Size limits exist too: 10 MB per base64-encoded image on the Claude API (5 MB on Amazon Bedrock) and 128 MB per request on the first-party Claude API, which you may reach before 600 frames.